**Q: `enableFileCheckpointing` isn't recognized in my options, and there's no `rewindFiles()` method either. Am I importing the wrong thing?**

Check your installed version first. `enableFileCheckpointing` turns on file checkpointing in the Claude Agent SDK, which tracks file changes during a session, and `rewindFiles()` restores files to a checkpoint. When either one is unavailable, you may be on an older SDK version. Updating to the latest release is the fix.

For TypeScript:

```bash
npm install @anthropic-ai/claude-agent-sdk@latest
```

For Python, where the equivalent names are `enable_file_checkpointing` and `rewind_files()`:

```bash
pip install --upgrade claude-agent-sdk
```